**Why debug mode can expose secrets in a Claude Code Base Action run**

Turning on GitHub Actions debug mode changes what the Claude Code Base Action prints: the complete JSON output becomes visible, and that output may expose secrets. The cause is an input that normally stays at `'false'` yet switches on automatically while debug mode is active, even if the workflow never set it. That input is `show_full_output`, and setting it deliberately brings the same risk of revealing secrets.